**Briefing: Codetenet in the Claude plugin marketplace**

Codetenet is a plugin in the Claude marketplace, made by Kasadara Technology Solutions. It appears under two categories, Engineering and Code, and its page at claude.com/marketplace/plugins/codetenet has an "Add to Claude" button.

*What it claims to be.* The listing describes Codetenet as "a comprehensive, language-agnostic software engineering skill" that guides AI coding agents. Language-agnostic means that the guidance is not tied to one programming language. According to the listing, the plugin takes agents through eight areas of work:

1. architecture
2. implementation
3. debugging
4. refactoring
5. security
6. performance
7. testing
8. code reviews

Across these areas, the listing says, the guidance draws on established engineering principles and laws.

*Developer tier.* Codetenet's developer tier is Verified. In the Claude plugin marketplace, Verified plugins come from developers whose identity Anthropic has verified. The label therefore concerns who the developer is, which in this case is Kasadara Technology Solutions.

*Keeping the claims apart.* Two kinds of statement sit side by side on the Codetenet page. The Verified tier reports a check of developer identity that Anthropic carried out. The words "comprehensive" and "language-agnostic", along with the eight areas of work, are the listing's own description of what the plugin does.